**I assumed my Admin API key works for every organization endpoint. Can I use it to edit a workload identity federation rule?**

No. The Claude API's beta Update Federation Rule endpoint (`POST /v1/organizations/federation_rules/{federation_rule_id}`) does not accept Admin API keys. It requires an OAuth access token that carries the `org:admin` scope. There are two ways to get such a token. One is to log in with the `ant` command and request the scope:

```bash
ant auth login --scope org:admin
```

The other is to obtain the token from a workload identity federation rule, which is a rule that mints OAuth access tokens for an external OIDC identity. Send the token in the `Authorization: Bearer` header of the update request.